One Claude API call in a Go service is misbehaving, and you want help investigating just that call. Because request options in the Anthropic Go SDK can be attached to an individual method call as well as to the client, a debugging aid can be added right where the problem is. The option that might be useful here is `option.WithDebugLog(nil)`.

```go
// params is an anthropic.MessageNewParams value
message, err := client.Messages.New(context.TODO(), params,
	option.WithDebugLog(nil),
)
```